An apprentice developer has finished a guided exercise in which a coding agent judged six specialist agents and changed one. She can't tell whether those judgments were right or how her numbers compare with anyone else's.

The support-desk example in the GitHub repository anthropics/single-agent-loop-kit includes reference material for this moment. Once Claude Code has finished, the runbook has her open `ANSWER-KEY.md`, which lists the verdict each subagent was built to deserve, and check the audit's verdicts against it.

For comparison, `example-run/` has the plan, results and traces from one real run of the runbook's prompt. A second run is in `example-run/as-tool/`, where the one change was the `diagnostics` subagent called as a tool. The example's README says to read `ANSWER-KEY.md` and `example-run/` after the audit.